**Q: How do I verify that nothing new is landing in our EFS bucket on Google Cloud? I planned to poll until the status hits `draining` and then wait for it to finish.**

A: That poll won't tell you. With Enterprise Frontier Safeguards (EFS, in beta), a customer-owned bucket's status becomes `draining` (**Draining** in the Claude Console) after the last workspace detaches, but it can show early and has no end date.

Check the bucket directly. Send test requests with no sensitive data from each workspace, then list `slab/`, where Sealed Safety Data arrives, using your own bucket name and Anthropic organization ID:

```bash
gcloud storage ls --recursive --long gs://acme-claude-retention/8a3f2c1e-5b7d-4e9a-a1c6-2f4e8d0b7c35/safeguards-data/slab/
```

Run it until no new objects arrive. Keep Anthropic's access in place until your Anthropic account team confirms that Anthropic has stopped using the bucket.